A non-lawyer who is about to get an AI use case approved, but has not yet consulted an attorney, is given a single page to take to one. That page sets out the questions to put to the attorney before green-lighting, the ways deployment could go wrong, any policies or red lines involved, the fit with the use case registry, and the use case itself with its scope. Claude is instructed to generate this 1-page summary by the use-case-triage skill, which belongs to the ai-governance-legal plugin in anthropics/claude-for-legal.